A print shop's old job-queue server checks only a password and ignores the login name. The developer giving Claude access leaves the name empty, as her earlier scripts did, and gets a `400` with no error code.

She is adding a `basic` credential to a Bundle through the Claude Tag API (beta, Claude Enterprise organizations only). This type carries `username` and `password` in its `auth` object. The `username` must be 1–512 bytes, so an empty string is outside the limit. The `password` is limited to 8,192 bytes. Both limits count bytes, not characters.

Since her server ignores the name, she can send any short `username` along with the password. Nothing was saved by the failed attempt, because the API stores nothing when it refuses a field in an add request.